**Telling Claude Desktop on 3P which permission set to use**

When users sign in to AWS through IAM Identity Center inside Claude Desktop on 3P, the third-party inference deployment of the app, an Amazon Bedrock setup has to say which permission set lets them run Claude. The account comes from `inferenceBedrockSsoAccountId`, and the permission set for that account is entered as a string in the **AWS SSO role name** field. That field corresponds to the key `inferenceBedrockSsoRoleName`, which the app has supported since version 1.6259.0.